**Reviewing files that Claude changed through Bash in VS Code**

Files modified by Claude's Bash commands can be reviewed in VS Code as of Claude Code 2.1.348, provided two conditions hold. The session must be in auto or bypass permissions mode, and the project must be a Git repository. Such files are listed in the view called Review Session Changes.